A data engineer at a publishing house loads the company's Anthropic member list into a spreadsheet with a single curl call. The sheet shows only some of her colleagues, however often she reruns it.

```bash
curl "https://api.anthropic.com/v1/organizations/users?limit=10"
```

(Headers are omitted above; an Admin API key goes in `x-api-key` or `authorization: Bearer`.)

The endpoint is part of Claude Platform's Admin API, which manages the organization. Over raw HTTP or curl, a list request such as `GET /v1/organizations/users?limit=10` returns one page. Further pages are fetched with cursor pagination, as laid out in the Admin API reference, so her script has to send more requests. Alternatively, an SDK can do the paging: in the Python SDK (releases from August 26, 2026 on), iterating over `client.beta.organization.users.list(limit=10)` fetches the additional pages automatically.